A real-estate listing writer calls Claude from many places through one shared client. A single nightly job has to go through a proxy, and the developer is about to copy the whole client setup into a second constructor for that one call.

The Anthropic Python SDK allows the HTTP client to be customized per request. Calling `with_options()` on the existing client with an `http_client` argument covers the nightly job without changing how the client was constructed:

```python
from anthropic import Anthropic, DefaultHttpxClient

client = Anthropic()

proxied = client.with_options(
    http_client=DefaultHttpxClient(proxy="http://my.test.proxy.example.com")
)
```

The job then sends its request through `proxied`. The `http_client` value must be an `httpx2` client, the HTTP library the SDK uses, and `DefaultHttpxClient` is the one that preserves SDK defaults such as timeouts and connection limits.